**When two places declare a plugin's components**

A Claude Code plugin can arrive with its own `plugin.json` while its marketplace entry in `marketplace.json` also lists `commands`, `agents`, `skills`, `hooks`, `outputStyles`, or `themes`. These six are called component fields. Claude Code needs a rule for the overlap: combine the entry's components with the plugin's manifest, or treat the overlap as a conflict. The entry's `strict` field sets that rule.